Diego maintains a thin HTTP client in his company's shared library and is adding a method that retrieves vaults from the Claude API. He has to decide which Anthropic-specific headers the method should let callers set, and what type each one takes.

The beta List Vaults endpoint, `GET /v1/vaults`, accepts three headers, each marked optional:

- `anthropic-version`, a string.
- `anthropic-beta`, an array of AnthropicBeta values.
- `anthropic-workspace-id`, a string.

His method should therefore model `anthropic-beta` as a list and the other two as single strings. Anthropic's example requests send `anthropic-version: 2026-10-21` and `anthropic-beta: managed-agents-2026-04-01`. The example for Claude Platform on AWS also sends `anthropic-workspace-id: $ANTHROPIC_AWS_WORKSPACE_ID`, so Diego keeps that header available for teams that call through AWS.